A repository agent that shares its name with a built-in Claude Code agent, `Explore` for example, needed a new name after December 16, 2026. Where a session lacked workspace trust, the repository's version was disregarded, and so were the tool and turn limits it defined. Claude Code 2.1.349 marked this as a breaking change to the self-hosted runner.